Full reproduction steps, environment details, logs or error messages, business impact and the customer timeline are the five things senior support should send when handing a problem to engineers. The recipient is the engineering team that covers the relevant product area, and the occasion is a confirmed bug, an infrastructure issue, a required code change or a need for system-level investigation. Anthropic's customer-escalation skill, in the customer-support plugin of the anthropics/knowledge-work-plugins repository, names this path L2 → Engineering, where L2 means senior support.